**`--task` on `mcpdo tools/call`**

The `--task` flag turns an `mcpdo tools/call` into a task-augmented call. `mcpdo` is the experimental connection client in the `@modelcontextprotocol/inspector` package. The flag matters on a legacy connection, where a plain `tools/call` refuses any tool that requires task support.

```bash
mcpdo @my-server tools/call --task start_job size:=large
```

Only legacy MCP servers are affected by `--task`. When the connection is modern, the server chooses for each request whether to return a task, and passing the flag changes nothing on the wire.